**When I approve a member's request for more spend, does that actually change their limit, or do I need a second call?**

One call does both. In the Claude Enterprise Admin API (public beta, Enterprise plans with usage credits enabled), `POST /v1/organizations/spend_limit_increase_requests/{spend_limit_increase_request_id}/approve` writes a per-user spend limit for the requester at the `amount` you send and moves the pending request to `approved`. It needs a key with the `write:spend_limits` scope. The response is the SpendLimitIncreaseRequest object in its `approved` status, plus an extra `spend_limit` field holding the SpendLimit that was written, so you can read the new limit straight from it.